**`reason` in a fallback credit result**

`reason` names the check that failed when `usage.fallback_credit.status` is `not_applied` in Claude's fallback credit beta (`fallback-credit-2026-07-01`). It matters because a retry carrying a refusal's token can succeed without the credit being applied, so success alone proves nothing about billing. After reading `reason` and correcting the problem, a new retry can often still redeem the token, provided it is sent within 5 minutes.